# Decision Guide: Slide Content Tools in the Zoho Show Plugin for Claude

The Claude marketplace listing for the Zoho Show plugin says that it can restructure existing decks, refine individual slides, and convert rough outlines into polished presentations that can be shared. When the work concerns the content of a slide, the tool names indicate where to look.

**If the slide involves sound or an image,** the media tools are `createSdkPresentationSlideAudio` and `createSdkPresentationSlidePicture`.

**If the slide involves a chart, flowchart or table as a whole,** the structured-content tools are `createSdkPresentationSlideStructuredChart`, `createSdkPresentationSlideStructuredFlowchart` and `createSdkPresentationSlideStructuredTable`.

**If the change concerns the rows, columns or cells of a table,** the plugin offers eight slide table tools. All of them start with `createSdkPresentationSlideTable`, and their endings fall into four pairs:

| Part of the table | Tool names |
|---|---|
| Columns | `createSdkPresentationSlideTableInsertcolumns`, `createSdkPresentationSlideTableDeletecolumns` |
| Rows | `createSdkPresentationSlideTableInsertrows`, `createSdkPresentationSlideTableDeleterows` |
| Cell merging | `createSdkPresentationSlideTableMergecells`, `createSdkPresentationSlideTableUnmergecells` |
| Cell text | `createSdkPresentationSlideTableSetcelltext`, `createSdkPresentationSlideTableEditcelltext` |

The word Table appears in two places in the Zoho Show plugin's names, and the two should be kept apart. `createSdkPresentationSlideStructuredTable` is one of the three structured-content tools and is not counted among the eight table tools. The endings of those eight also use a single capital letter, as in `Insertcolumns` and `Setcelltext`.